`actor=app` is what the Linear × Claude Managed Agents setup guide calls the "load-bearing" OAuth parameter. It works together with a scope setting:

```
scope=app:assignable,app:mentionable
actor=app
```

This combination creates an app user in the Linear workspace, and that app user shows up in the @-picker. A personal `LINEAR_API_KEY` won't do this. The bridge, the service that relays between Linear and Managed Agents, must post back as the app by using the OAuth token.